`"updates"` is a beta value of `thinking.display` on the Claude Messages API. It reveals the text of progress updates, the short notes Claude writes between tool calls. Because of its beta status, each request that uses the value has to send the `thinking-display-updates-2026-08-18` beta. Amazon Bedrock (bedrock-runtime) takes the beta inside the request body, in the `anthropic_beta` array:

```json
"anthropic_beta": ["thinking-display-updates-2026-08-18"]
```